**Readiness checklist: before you rely on risk detection in self-hosted Managed Agents**

Work through this list on a self-hosted Claude Managed Agents server before your team counts on risk detection to check sessions and send email about flagged ones.

*The feature can appear in the console.* Any one of these seven conditions can hide it:

1. The server uses your own authorization service, which turns risk detection off.
2. The server is set up for several tenants, or to reject calls that have no workspace.
3. The release predates risk detection, so the server needs an upgrade.
4. `risk_detection.serve` is `false`. Take the setting out of the settings file and apply the change. A Docker Compose `.env` file may also set `CMA_RISK_DETECTION__SERVE`; delete that line and follow the Docker Compose restart step.
5. The database migration hasn't been applied.
6. The servers' database role has no privileges on the new tables.
7. A proxy doesn't pass `/cma-server/console/features` along with the caller's `Authorization` header. Every proxy has to pass it.

*Checks can run.* Confirm that the server's inference credential is able to call `claude-haiku-5-5` and that your inference provider's requirements are met. If checks keep failing later, the provider's answer appears as `status` in the `call failed` lines of the server log.

*Email is configured early.* An email about flagged sessions goes out only when a daily check finds new high-risk sessions. Sessions that a daily check found while the server had no `mail` settings never produce an email, so adding the settings afterward doesn't deliver those notices.

*Emails lead somewhere.* Set `console.url` and apply the change so that the messages link to the console. The value is an `https` address with only the scheme, host, and port.